Tool use came out of beta on May 30, 2024, on three platforms: the Claude API, Amazon Bedrock, and Vertex AI. From that date, no beta header was required for it. Support for tool use in the Console Workbench was a separate, later addition that Anthropic made on November 20, 2024.